`cache_control={"type": "ephemeral"}` is an optional top-level argument to the Python SDK's message thread helper, and passing it caches each turn. The TypeScript form is `cache_control: { type: "ephemeral" }`. The helper manages a message thread, a beta Claude Messages API feature that keeps the conversation on the server. Top-level `cache_control` must keep the same value on every request of a thread.

```python
import anthropic

client = anthropic.Anthropic()
thread = client.beta.messages.thread(
    model="claude-opus-5-6",
    max_tokens=16000,
    cache_control={"type": "ephemeral"},
    system="You are a support agent for Acme. Keep replies short.",
)
```